**Lesson: following a metric id through a multi-metric eval**

One score is often too little to describe a Claude-powered app. The hill-climbing workflow (`/claude-api hillclimb`), which reruns a fixed eval after each change, supports several metrics, tied together across files by their ids.

*Declaration.* `_state.json`, the loop's state and report config, can list metrics of mixed kinds and state the goal:

```json
"goal": {"target": "pass", "direction": "higher", "hold": ["cost_usd"]},
"metrics": [
  {"id": "pass",      "kind": "binary", "label": "Pass"},
  {"id": "quality",   "kind": "judge"},
  {"id": "verbosity", "kind": "float",  "better": "lower"}
]
```

This goal reads: push `pass` higher and hold `cost_usd`. The report's headline is the first `binary` metric, or `metrics[0]` if none is binary.

*Measurement.* Each row of `results.jsonl` reuses the ids:

```json
"grade": {"pass": 1, "quality": 7.2, "verbosity": 3.0},
"explanation": {"quality": "Cites two sources; balanced."}
```

`grade` is a `{metric_id: number}` dict here, although a bare bool or number is accepted as well. `explanation` is optional and stores the judge's reasoning for judge-kind metrics such as `quality`.

*Omission.* Leaving `metrics` out of `_state.json` is allowed. The report adapter then infers the list from the union of the grade keys it finds, which for rows like the one above gives `pass`, `quality` and `verbosity`. Perf keys such as `latency_s` are treated more strictly and are read by exact name.

*History.* `trajectory/scores.tsv` tracks the primary metric only. It has a row per case and a column per round, and each cell is the case's mean score on that metric.